**Signing in to Subtotal: For Shoppers**

Subtotal: For Shoppers, a Claude marketplace plugin for asking about purchases from linked retail accounts, supports two ways of signing in. Users sign in to Subtotal with their email. As an alternative, a user can sign in with a retail account, and that route gives read-only access to that one store.